In the sign-up flow of a bug-bounty triage service, a developer wants a new customer sent to Anthropic's Verification Portal straight away. The first draft requests the link before anything about the customer has been registered with the Claude API.

The order has to be reversed. An enrollment link belongs to a user profile, the record that identifies one end customer's traffic, and the profile must exist before a link can be created for it. Once the profile exists, the service calls `POST /v1/user_profiles/{id}/action_urls`, putting the user profile's ID in the path and setting `action.type` to `enroll_end_user` in the request body:

```json
{
  "action": { "type": "enroll_end_user" }
}
```

This endpoint isn't the one used on Claude Platform on AWS, which has `POST /v1/user_profiles/{id}/enrollment_url`, and it is not available on Microsoft Foundry.